**Q: Is the Zoho Invoice connector for Claude read-only? I assumed it just looks up invoices.**

No, it does more than look things up, and it covers more than invoices. The Zoho Invoice MCP connector is the plugin in the Claude marketplace on claude.com that lets AI assistants work with invoicing and payment data through natural language. Its listing says that it can create, retrieve, update and manage records, so retrieval is only one of four stated actions. The listing names five kinds of records that these actions apply to: invoices, customers, estimates, expenses and payments. Creating an estimate or updating a customer therefore falls within what the listing describes.